To fetch a first page of project activity for a Claude Enterprise organization from the command line, put an API key with the `read:analytics` scope in `ANTHROPIC_API_KEY` and run:

```bash
curl https://api.anthropic.com/v1/organizations/analytics/apps/chat/projects \
    -H 'anthropic-version: 2026-10-21' \
    -H "Authorization: Bearer $ANTHROPIC_API_KEY"
```

The first header sets the `anthropic-version` value and the second passes the key as a bearer token. No query parameters such as `date` or `limit` are included. This GET request is the minimal call to Get Chat Project Usage, a beta endpoint of the Claude API.